Bilal switches between a personal account and a client's account on the same machine. To find out which state Claude Code is in, or to sign out at the end of a contract, he launches a full interactive session, looks around and quits again. He'd prefer plain commands at the shell prompt.

Claude Code 2.1.41 (February 13, 2026) added three CLI subcommands for authentication, one each for signing in, checking the status and signing out:

```
claude auth login
claude auth status
claude auth logout
```

To change accounts, Bilal runs `claude auth logout` and then `claude auth login`. When he only wants to check his authentication status, he runs `claude auth status`. All three arrived in the same release, so `claude --version` should report 2.1.41 or later.